**Which file do I fingerprint at the start, `tls.crt`? I assumed so, since that's what we deployed to our Claude Enterprise MCP tunnel.**

Not `tls.crt`. That file is the server certificate you supplied, and the value you need identifies its issuer. When you replace the certificate authority (CA) of a server certificate you supplied, find the `ca.crt` of the CA that signed the currently deployed `tls.crt`, print its SHA-256 fingerprint, and record the result. This is the first step after preparation, before you create the new CA. The recorded value matters at the end: once the tool-call test passes, an Owner uses it to pick the right CA to revoke under **Certificates** on the tunnel's page in claude.ai.